Reviewing her Claude Code settings, Lucía finds an older entry, `projectInstructions` set to `both`, and wonders whether it still does anything.

That is the first key of the option of agents-md, the built-in plugin that reads `AGENTS.md` as project instructions. The option is now `instructionFiles`. A value stored under the old key is honoured for now, while `instructionFiles` reads as its default:

- `none` as `managed-only`
- `claude` as `claude-md`
- `agents-fallback` as `claude-md-or-agents-md`
- `both` as `claude-md-and-agents-md`
- any other value as `claude-md`, which adds nothing, and never as the default, which loads `AGENTS.md`

The first `session.start` of a load says in the transcript how the value was read. Once `instructionFiles` is set to anything but its default, the old key is not read and the transcript says to remove it. Lucía's replacement value is `claude-md-and-agents-md`.